Both sides of a wrapped MCP setup hold a copy of the tool list: Anthropic has the definitions you declared, and your self-hosted sandbox worker has what it listed at startup. In Claude Managed Agents (beta), a change on the server therefore needs two actions in order. Declare the tools again, then restart the worker. For the first action you can work on the agent itself, or target an existing session by updating the agent configuration, an option that requires the session to be idle.